Scheduled tasks that users already deleted can reappear and execute after an Enterprise Admin Console organization moves Claude Desktop to a temporary outage profile, one that turns `bootstrapEnabled` off. The trigger is a repeat of the automatic import, caused by a setting that may have been in the profile long before the outage. Take it out of the profile's `claudeAiImport` value and, on Windows devices, out of the registry too. That setting is `automatic3pImport`.